A freelance marketer named Tobias manages Facebook ads for a chain of gyms. He usually works from files exported from Ads Manager. He would like to try working live, but he fears a tool might alter a campaign without his say.

Meta Ads Skills by PaidSync.ai, a plugin on the Claude marketplace, supports both ways of working. Tobias can give it his Ads Manager exports, or he can work live through the PaidSync connector that comes bundled with the plugin. On the question of unwanted edits, PaidSync.ai's listing says that the skills ask for the user's approval before any change. Tobias can therefore stay with exports for now and move to the live route later, where, by PaidSync.ai's account, a change waits for his approval.